**What a failed metrics fetch does to the weather report**

Absent data is not read as evidence of health by the status-reporting weather routine in anthropics/oncall-kit, Anthropic's GitHub repository. In the fictional weather-week example, the metrics fetch fails on Wednesday at 03:20. The routine notes this as `data_gaps=["metrics"]`, keeps its health label, the mood, at the previous level of `partly_cloudy`, and skips posting to the channel. The principle behind that choice, that a missing signal is not a green signal, is numbered rule 18.